Every wedding toast from a speechwriting app should open with "Friends and family," yet drafts often arrive behind an introductory line. The app calls `claude-opus-4-5-20251101`, which is deprecated on Anthropic-operated platforms.

That model accepts a prefill: text the developer writes in an `assistant` message and places last in `messages`. Placed anywhere else, an `assistant` message isn't a prefill. A prefill sets how the response starts, whether in a fixed format or with no preamble. The Claude Messages API returns only the continuation, so this Python code joins the two parts:

```python
prefill = "Friends and family,"
message = anthropic.Anthropic().messages.create(
    model="claude-opus-4-5-20251101",
    max_tokens=1024,
    messages=[
        {"role": "user", "content": "Write a toast for Ana and Sam."},
        {"role": "assistant", "content": prefill},
    ],
)
rest = next(block.text for block in message.content if block.type == "text")
toast = prefill + rest
```

Only non-retired Claude 4.5 and earlier models accept this. All other models return a 400 error.